Two Apps can be behind a linked or unlinked GitHub installation in the Claude Compliance API feed (`GET /v1/compliance/activities`): the Claude GitHub App and the Claude Approvals GitHub App. Only the Approvals App is marked explicitly, by the value `claude_approvals`, while an installation of the Claude GitHub App is recognized by the marker being absent. The schema also permits `"unspecified"` and null. This marker is the optional `github_app` field on `github_app_installation_linked` and `github_app_installation_unlinked` activities.